A meal-planning app sometimes tells users that no shopping list was produced. Seconds later, a refresh shows the file. The backend asks for the agent's output the instant the agent stops working.

This matches a known timing detail of Claude Managed Agents. A brief indexing lag of about 1-3 seconds separates the `session.status_idle` event, which reports that the session has gone idle, from output files appearing in `files.list`. The remedy is to retry once or twice when the list is empty. With the TypeScript SDK:

```typescript
import { setTimeout as sleep } from "node:timers/promises";

const list = () =>
  client.beta.files.list({
    scope_id: session.id,
    betas: ["managed-agents-2026-04-01"],
  });

let files = await list();
for (let i = 0; i < 2 && files.data.length === 0; i++) {
  await sleep(2000);
  files = await list();
}
```

The two-second wait is the app's own choice. This emptiness check suits sessions without mounted inputs, because mounted files also appear in the list.